`client.Beta.Organization.ServiceAccounts.Workspaces.Remove` is the beta method in the Anthropic Go SDK that calls DELETE /v1/organizations/service_accounts/{service_account_id}/workspaces/{workspace_id}. It returns `*anthropic.BetaOrganizationServiceAccountWorkspaceRemoveResponse` and an `error`. The string after the context is the workspace ID, followed by params of type `anthropic.BetaOrganizationServiceAccountWorkspaceRemoveParams`. This differs from `Workspaces.List` and `Workspaces.Add` on the same service, where that string is the service account ID.

```go
client.Beta.Organization.ServiceAccounts.Workspaces.Remove(ctx context.Context, workspaceID string, params anthropic.BetaOrganizationServiceAccountWorkspaceRemoveParams) (*anthropic.BetaOrganizationServiceAccountWorkspaceRemoveResponse, error)
```